**Archiving, deleting and changing Jira Cloud issues**

Archiving is a Premium feature in Jira Cloud, done by sending `{"issueIdsOrKeys":["PROJ-1"]}` to `PUT /rest/api/3/issue/archive`. Removing an issue uses `DELETE /rest/api/3/issue/{keyOrId}`, and one that has subtasks needs the parameter `deleteSubtasks=true`. To add label `x` and remove label `y`, send operations such as `{"update":{"labels":[{"add":"x"},{"remove":"y"}]}}`; to set values directly, send `{"fields":{...}}`, alone or in the same body. According to the `jira-api` skill of Anthropic's Jira plugin (anthropics/claude-tag-plugins), a `204` marks success for that update call, `PUT /rest/api/3/issue/{keyOrId}`.